**Q: Just confirming before my team tries it: anything Anthropic's regulatory-legal plugin produces still has to go past a lawyer, right?**

Yes. The plugin's README in claude-for-legal says every output is "a draft for attorney review — cited, flagged, and gated — not a legal conclusion." It divides the work this way: the plugin reads the documents, applies your playbook, finds the issues and drafts the memo, and a lawyer then reviews, verifies and decides. According to the same README, privilege markers are applied conservatively so that nothing waives by accident. Consequential actions, such as filing, sending and executing, are gated behind explicit confirmation.